The waiting loop in a hardware store's Rust program never exits. The program sends Claude a bulk set of prompts for shelf-label text, then keeps checking the status on the value it received at submission, which never changes.

That value only shows the state at the moment it was fetched. With the Message Batches API on Claude Platform, a batch is finished when `batch.processing_status` equals `MessageBatchProcessingStatus::Ended`. Until it does, code using the Anthropic Rust SDK fetches the current state again with `retrieve` and assigns it over the old value. The reassignment is the reason `batch` is declared `mut`:

```rust
let batches = client.messages().batches();
let mut batch = batches.create(requests).await?;

while batch.processing_status != MessageBatchProcessingStatus::Ended {
    tokio::time::sleep(std::time::Duration::from_secs(60)).await;
    batch = batches.retrieve(&batch.id).await?;
}
```

`MessageBatchProcessingStatus` is imported from `anthropic::types::messages::batches`, and the sleep needs `cargo add tokio --features time`.